**What is the weather-week.md file in Anthropic's oncall-kit repo? Is it a real log from somebody's pager?**

It is not real. The file `examples/run1-webshop/weather-week.md` in the GitHub repository anthropics/oncall-kit is marked as a fictional example artifact. It excerpts the cycle log of one week of a checkout "weather" routine at a made-up web shop, where "weather" means a recurring status summary for the on-call channel. Each log line records a timestamp, what the routine computed, and whether it posted or skipped. A typical skip line reads:

```
Tue 13:10  full cycle · sunny · no gate fired · skip ("channel picture current")
```

The point of the excerpt is to show how the routine chooses between posting an update and staying quiet.